**Q: I was told Claude apps gateway only works with a client secret. Our identity provider uses certificates for app credentials, so are we stuck?**

You're not stuck, because a client secret is only one of two ways the Claude apps gateway can authenticate to your identity provider (IdP). The gateway can use the client secret of the OAuth registration you created for it. If your IdP uses certificate credentials instead, you upload a certificate to that registration, and the gateway authenticates with the certificate.

Either way, the registration itself is the same kind: a confidential OAuth/OpenID Connect web application with the single redirect URI `https://<gateway>/oauth/callback`, assigned to the users or groups who should have gateway access.